An associate has a brief to file in the morning and a separate request from a client operating in several states who wants to know how breach notification rules differ. Two artifacts, interactive tools in the Claude for Legal gallery, fit these jobs. Cite check compares a legal document against its sources and flags three kinds of problem: quotes that don't match, wrong page numbers, and sources that fail to support the claim they are cited for. Jurisdiction survey matrix takes one legal topic, such as data breach notice rules, and lays it out across states or countries in a single table, with links to the underlying law. In Anthropic's workflow, Claude makes the first pass and the associate applies her judgment to the results.